**Q: The agent can clearly see the URL, since it's right there in its context. So why won't `web_fetch` open it? This is self-hosted Claude Managed Agents.**

Seeing a URL isn't sufficient; where it came from decides whether it can be fetched. A link that shows up only in a system prompt, a file or an MCP tool result can't be fetched.

The accepted origins are a user message, a custom tool result, a search result or a page that was already fetched. To fix your case, put the URL in a user message. For example, if a changelog link lives only in a file, include that link in the message that asks the agent to read the changelog.